Turning off dynamic workflows (beta) on a self-hosted Claude Managed Agents server blocks new sessions with any agent that still has them. Prepare before making the change. List your agents, find those whose multiagent type is `multiagent_20261001`, and have their owners turn workflows off in the agent's workflow settings. If a scheduled deployment or a client uses an earlier version of one of those agents, ask its creator to switch to the new version.